After routing all model traffic through an internal server, an IT lead at a design agency expects laptops to stop contacting Anthropic directly. Her network dashboard still shows small requests from them.

With Claude apps gateway, developers' Claude Code CLIs still send two kinds of request to Anthropic: version checks, and hostname checks for WebFetch. They continue unless both of these are set:

```
CLAUDE_CODE_DISABLE_NONESSENTIAL_TRAFFIC=1
skipWebFetchPreflight: true
```

The first is an environment variable and the second is a setting. Both concern the CLI on the client machines, which is where these requests originate. Plugin marketplace requests are a separate case with their own off switches. `CLAUDE_CODE_DISABLE_NONESSENTIAL_TRAFFIC=1` doesn't stop the first registration of the official marketplace, so she may still see that traffic after applying the two values above.